**No 400, yet no output either**

A seed company wants fresh planting guides for every variety it sells and sends the work through batch processing. The requests reuse its chat assistant's setup, which includes the wait tool for slow soil-data lookups. The developer's handler watches for 400 errors and sees none, but guides are missing.

Batch processing on Claude Platform doesn't support async tools, and the failure looks different there. A batched request that includes the wait tool, or any `tool_result` block with a `status` field, ends with an `errored` result rather than a 400 error. Check batch results for `errored` entries to find the affected requests, and send any request that needs the wait tool or a `status` field to the Messages API outside a batch.